The `workflows` field belongs to the `multiagent_20261001` configuration of a Managed Agents session in the beta Claude API, and it states whether the agent can start workflow runs. It takes two forms. The enabled form has `type: "enabled"` plus `inline_agents`, which says whether a run's plan can define unsaved agents, and `predefined_agents`, the saved agents that a run's plan can use. The disabled form means the agent cannot start workflow runs:

```json
"workflows": { "type": "disabled" }
```